The README of the Ralph Loop plugin for Claude Code reports three real-world results for the Ralph approach, in which an AI agent is fed the same prompt repeatedly until a task is complete. It says that 6 repositories were successfully generated overnight in Y Combinator hackathon testing, that one $50k contract was completed for $297 in API costs, and that an entire programming language called "cursed" was created over 3 months.